**What the Anthropic Economic Index plugin provides**

The Anthropic Economic Index plugin is a read-only plugin for Claude that returns four kinds of information about Claude usage:

- worldwide usage patterns
- country and subregion profiles
- occupation and task breakdowns
- side-by-side regional comparisons

All four come from the Anthropic Economic Index, a public dataset measured from Claude conversations.